After months of discussion, a working group has agreed to sponsor Dmitri's idea for new behavior in the Model Context Protocol (MCP). He has written the proposal and built a prototype, and he is now listing what else stands between his document and the finish line.

One item belongs on that list: a conformance scenario. Protocol changes go through a Specification Enhancement Proposal (SEP), and a Standards Track SEP with observable protocol behavior needs a conformance scenario to reach Final status. The requirement is stated for proposals that meet both conditions, being on the Standards Track and having protocol behavior that can be observed. Dmitri's proposal meets both.

Conformance scenarios are kept at https://github.com/modelcontextprotocol/conformance, separate from the specification repository that holds SEPs. Writing these scenarios is also listed as a general way to help the MCP project.